A toy manufacturer writes its assembly instructions with Claude Models on Google Cloud (Anthropic managed). One engineer, fresh from an AWS shop, drafts a ticket requesting an Amazon S3 bucket and an AWS KMS key so that the company can own the storage and encryption for this workload.

The ticket names the wrong cloud. The feature in question is Enterprise Frontier Safeguards (EFS), a beta that offers eligible organizations Zero Data Retention by writing Sealed Safety Data, the encrypted prompts, responses and model reasoning, to a bucket that the customer owns. On Claude Models on Google Cloud (Anthropic managed), EFS keeps both pieces in Google Cloud:

- **Bucket:** Google Cloud Storage.
- **Customer-managed encryption keys (CMEK):** Google Cloud KMS.

The engineer should rewrite the request for those two services. Anthropic limits the number of buckets and workspaces for Google Cloud Storage, so a bucket-per-workspace plan needs a conversation with the Anthropic account team first.